**Our dashboard counts Claude API overloads by rescuing `OverloadedError` in Ruby. Does that capture every `overloaded_error`?**

It can miss some. The SDK's error classes and status checks go by HTTP status and error code, and they ignore the `error.type` value in the response body. `OverloadedError` means status 529. A 503 whose type is `overloaded_error` counts as a 5xx, so in Ruby it lands in `InternalServerError`. To count by type, read the type directly:

```ruby
begin
  # Claude API call
rescue Anthropic::Errors::APIStatusError => e
  # count the overload
  warn "overloaded" if e.type == :overloaded_error
end
```

Ruby returns `type` as a symbol. The rule holds in the other SDKs too. The accessor is `type` in Python and TypeScript, `Type` in C#, `Type()` in Go, `type()` in Java, `getType()` in PHP, and `error_type()` in Rust.